The instructions, repositories, plugins, credentials, and domains that reach Claude in a channel can shift through manual edits in claude.ai, because these are among the things that Claude Tag Bundles hold. Claude Tag read-only mode, paired with the beta Claude Tag API for Claude Enterprise organizations, only partly locks that access. It allows organization owners and Claude Tag admins to create Bundles and alter their contents, allows limited changes by some other people, and opens a channel's own Bundle to anyone who can edit the channel.